**Claude Code has `viewMode`, `verbose`, `/focus` and `--verbose`. Which one wins?**

The `--verbose` flag takes precedence over both the `viewMode` key and the `verbose` key for one session. Without the flag, `viewMode`, the key that sets the transcript view Claude Code starts in, is decisive once it has a value: it overrides your sticky `/focus` selection and also the `verbose` setting. It can live in a user, project, local or managed settings file. By default `viewMode` is unset, and then the `verbose` setting and your most recent `/focus` choice determine the view.

For example, with this file the session starts in focus view (in the terminal, this needs the fullscreen renderer) unless you pass `--verbose`:

```json
{
  "viewMode": "focus",
  "verbose": true
}
```